**Q: I ran `mcp-publisher init`, edited my `server.json`, and logged in with GitHub. What's the actual command that puts my server in the MCP Registry?**

From your server project directory, run:

```bash
mcp-publisher publish
```

That is the last step of the flow. The `mcp-publisher` CLI tool is the official publisher for the MCP Registry, and `publish` sends your `server.json` metadata to it. It comes after the two things you have already done: creating `server.json` (for example with `mcp-publisher init`) and authenticating (for example with `mcp-publisher login github`).

Be aware that the MCP Registry is still in preview. Breaking changes or data resets may happen before general availability.